**Q: What example agents can I study for the Claude Agent SDK? I'm after web research, subagents, and hooking into GitHub.**

Three September 2025 recipes in the Claude Cookbook (platform.claude.com/cookbook), all by Rodrigo Olivares and Jiri De Jonghe, line up with that list.

- For web research, "The one-liner research agent" builds an autonomous research agent using the Claude Code SDK with WebSearch.
- For subagents, "The chief of staff agent" builds multi-agent systems with subagents, hooks, output styles, and plan mode.
- For GitHub, "The observability agent" connects agents to external systems through MCP servers, applied to GitHub monitoring and CI workflows.

All three carry the Claude Agent SDK and Agent Patterns tags, including the research recipe, whose description uses the name Claude Code SDK.